**Q: `too_many_connector_requests` on approve. That's a rate limit, right? Back off and retry?**

It isn't a rate limit, and retrying will not help. The Admin API's Approve Connector Request endpoint (`POST /v1/organizations/connector_requests/{directory_connector_id}/approve`) returns HTTP 400 with error code `too_many_connector_requests` when there are more connector requests than the endpoint can read in one call. Read the error message, which says which filter, if any, narrows the call.

Rate limiting shows up differently. Approvals that enable a connector are rate limited for each organization, beyond the Admin API's request limits, and that case returns `429`, meaning nothing changed.

Both errors come from the Connectors API, which is in beta, requires the header `anthropic-beta: ce-connectors-2026-09-16`, and is available only to Claude Enterprise organizations without HIPAA readiness enabled.